**The no-token rule for Claude Tag federated agent access reports**

"Never send a token itself" is the rule for reporting a Claude Tag federated agent access problem to your Anthropic account team. It covers every connection type: gateway, AWS role, Google Cloud identity, and authorization server. Anthropic doesn't need the token, because its logs record why a token was refused or not issued. The time of the request and the name of the connection are enough for Anthropic to find the matching entry.